A drug safety specialist joining a phase 3 trial needs the reporting deadlines that apply when a patient has an unexpected serious reaction, and she wants to see what must be in place before the trial starts.

The clinical-trial-protocol skill in Anthropic's anthropics/healthcare repository lists these for Phase 2 or 3 drug studies under 21 CFR 312, in its guidance for protocol Section 10.6. Safety reporting has two deadlines: 15 days for unexpected related serious adverse events (SAEs), and 7 days for fatal or life-threatening ones. The investigational new drug (IND) submission goes to the FDA for a 30-day review, and the study may proceed if there is no hold. The study also needs institutional review board (IRB) approval and informed consent under 21 CFR 50. Annual reports cover safety, progress, amendments and investigator's brochure (IB) updates. Generated protocols are not regulatory advice.